**Seeing how an environment was configured at creation or deletion**

Two points in an environment's life come with a configuration summary in the Claude Compliance API activity feed (`GET /v1/compliance/activities`). The starting configuration is attached to the `environment_created` record, and the configuration in place at deletion time is attached to the `environment_deleted` record. Archiving is different: an `environment_archived` record carries no such summary. Where the summary exists, it is found in the field named `config`.